# Worked example: reading a child organization's Connector Request Block

An administrator at a Claude Enterprise parent organization wants to see whether one child organization blocks a particular directory connector. A Connector Request Block is the object that stops an organization's members from asking for such a connector. It is read with the Get Connector Request Block endpoint of the Claude API's beta Connectors API, which is limited to Claude Enterprise and excludes Claude Platform (Claude Console) organizations and organizations with HIPAA readiness enabled.

The administrator holds an Admin API key with the `read:org_audit` scope, created for all of the parent's linked organizations. Such a key, like a `read:compliance_org_data` key created the same way, can use the `organization_id` query parameter to read a child organization instead of the one the key was created in.

```bash
curl "https://api.anthropic.com/v1/organizations/connector_request_blocks/$DIRECTORY_CONNECTOR_ID?organization_id=$CHILD_ORG_ID" \
    -H 'anthropic-version: 2026-10-21' \
    -H 'anthropic-beta: ce-connectors-2026-09-16' \
    -H "Authorization: Bearer $ANTHROPIC_API_KEY"
```

Different values of `CHILD_ORG_ID` lead to different outcomes:

- The child's UUID is accepted, and so is its ID with the `org_` prefix.
- The child's display name is neither of those forms, so the response is a 400.
- A well-formed ID of an organization that is not a child of the key's parent returns a 404.
- The ID of a child where the Connectors API is not available returns a 404 too.

The parameter is optional in general. Had this key been one with no organization of its own, however, `organization_id` would be mandatory on every call.